To challenge a change Anthropic made to your Claude profile (in beta on Ultra plans), or to say you've corrected the issue, answer the email Anthropic sent or get in touch with support. Support also takes requests about an error you made in your username, with no guarantee that it will be changed. When a profile restriction ends, the profile doesn't return to public on its own, and you have to make it public yourself. While the profile is turned off, Claude shows the notice "Anthropic has turned off your profile for now."